**I've approved about thirty drafts in a row without changing a word. If I tell Claude "just send them from now on," that switches on auto-send, right?**

No. The speed-to-lead skill in Anthropic's Small Business plugin has no auto-send mode, and saying "just send them from now on" does not create one. The skill's gotchas file grants that an owner with thirty unedited approvals behind them is being reasonable in asking. Even so, it holds that a reply going out in the owner's name remains the owner's decision, and that the single occasion when a draft is wrong is exactly when they needed to see it. Treating "you can just send the easy ones" as standing permission is listed as the bad behavior.